**Each of our customers has their own instance, so when they add our connector, Claude first shows a field where they paste the server URL. Will "Continue with Claude" sign-up appear after that?**

Your connector doesn't qualify while that field exists. Sign-up with Claude from a connector, currently a Beta Service, requires that Claude shows no form before the connector connects. A field for a server URL is one example of such a form, and a region picker is another.

A related condition affects your setup too: the connector's listing must have one server address. To offer new users sign-up through **Continue with Claude**, you would need a connector that connects without asking for the URL or for any other form input in Claude beforehand.